An automated test for a news-clipping service asserts that, in every trace, tool activity and model activity take strict turns: one finishes, and then the other begins. After the team enables async tools, the test starts failing on sessions that otherwise produce good clippings.

The assertion is too strict. With async tools in Claude Managed Agents (a beta feature, header `managed-agents-2026-04-01`), the OpenTelemetry span of a call that the API runs can overlap model requests. A span marks a timed operation, so a call's span and a model request can cover some of the same time range in a valid trace.

The fix is to remove the no-overlap check. A sounder assertion tests the structure: the span of each call that the API runs is a child of the turn span in which it runs. The test shouldn't look for script spans, because scripts have none.